**One reason code, two outcomes: `indeterminate` in Claude Managed Agents**

The reason code `indeterminate` turns up on tool-use events in Claude Managed Agents when a tool uses the `auto` permission policy and the server, evaluating a call, reaches no determination. The code alone does not say what became of the call.

It lives inside `evaluation`, the object on most tool-use events whose `type` identifies the policy responsible for the outcome. For `auto`, that object also contains a nested `evaluated_permission` with the server's determination, and `ask` and `deny` outcomes add a `reason_code`. An `allow` outcome has none.

| | Held for approval | Not held |
|---|---|---|
| Top-level `evaluated_permission` | `"ask"` | `"deny"` |
| Nested `evaluated_permission` | `{"type": "ask", "reason_code": "indeterminate"}` | `{"type": "deny", "reason_code": "indeterminate"}` |
| State of the call | Paused until you approve or refuse it | Denied, with no approval step |
| Client response | Send `user.tool_confirmation` | A `user.tool_confirmation` is rejected with a 400 |

In the first column the server leaves the decision to you. In the second, it had no determination either, but it did not keep the call waiting. Running out of credits or reaching an organization spend limit are examples of what leads there. Neither column reports a high-risk finding; that case uses the code `high_risk` with a `deny` outcome.

A client therefore branches on the outcome and the code together. Both values suit an audit record. The code is meant for that kind of program logic and record keeping, and it should not be displayed to end users as a message.